**Briefing: The Code Review Plugin and GitHub**

**Subject.** The Code Review Plugin provides `/code-review`, a command for automated review of pull requests (PRs). It is part of Anthropic's claude-plugins-official repository, was written by Boris Cherny, and is listed in its README as version 1.0.0.

**How it reaches GitHub.** Integration goes through the GitHub CLI, invoked as `gh`. With it the plugin views the details and diff of a PR, fetches repository data, reads git blame and history, and posts review comments.

**When `gh` commands fail.** Three fixes apply. The CLI has to be installed, which on macOS is done with `brew install gh`. It has to be authenticated, using `gh auth login`. The repository also needs a GitHub remote, and that should be verified.

**How reviews point at code.** Reviews link directly to the code in question, and those links render correctly in GitHub only in one exact shape:

```
https://github.com/owner/repo/blob/[full-sha]/path/file.ext#L[start]-L[end]
```

Three rules govern that link:

1. The SHA, the commit's identifier, is written in full. An abbreviated SHA is not acceptable.
2. Lines are marked with the `#L` notation.
3. A line range is included, with at least 1 line of context.

A link that displays incorrectly in a posted review should be compared against this format and these three rules.